**Refactoring notes: retiring a hand-written HTTP helper next to the Claude SDK**

A TypeScript project kept a small HTTP helper beside the Anthropic TypeScript SDK for everything the SDK's types didn't cover. Each of its jobs has an equivalent on the SDK client.

**Job 1: calling a path outside the documented API.** The client has methods named after HTTP verbs, such as `client.get` and `client.post`. They take the path and an options object, and they honor client options, retries among them.

```typescript
await client.post("/some/path", {
  body: { some_prop: "foo" },
  query: { some_query_arg: "bar" }
});
```

**Job 2: attaching an unlisted parameter to a batch lookup.** Putting it among the method's parameters fails quietly. `client.messages.batches.retrieve()` has no query or body parameters of its own, and on calls like that, as on `DELETE` requests, the SDK discards extras with no error. A request option in the last argument carries it instead:

```typescript
await client.messages.batches.retrieve(id, {}, { query: { baz: "value" } });
```

These options overwrite. A `query` option displaces the query parameters a method would send, so those must be listed again. A `body` option displaces the full body, which on `client.messages.create()` means sending no `model` and no `messages`. For additional headers there is the `headers` option.

**Job 3: reading a response property the types omit.** No second fetch is needed, because the SDK neither strips nor validates extra properties in the API's response. A cast to the required type exposes them, and so does a compiler directive (`baz` is a placeholder name):

```typescript
const message = await client.messages.create({
  max_tokens: 1024,
  messages: [{ role: "user", content: "Hello, Claude" }],
  model: "claude-opus-5-6"
});
// @ts-expect-error baz is not in the types
console.log(message.baz);
```